Rosa is writing engineering guidelines for a meal delivery company with about thirty repositories, some serving customers and some holding experiments. She needs a simple rule for when automated vulnerability checks should run and where.

The recommended practice for Claude Code's automated security reviews gives her three items. Developers should run the `/security-review` command in a Claude Code session before committing significant changes. The security review GitHub action, which reviews pull requests automatically when they are opened, should be configured for all repositories containing production code. The team should also consider adjusting the filtering rules, which the action applies to reduce false positives, based on its specific security requirements and the characteristics of its codebase.

Her guidelines should keep existing security practices and manual code reviews in place, because these automated checks complement them and do not replace them.